Fifty seats at USD 360 come to USD 18K, the figure already on the deal, which is why the amount is left alone in Anthropic's made-up Acme scenario. The same customer email does contradict two other HubSpot fields. It shows that the listed next step has been completed, and it gives a later expected signing time than the recorded close date, so both fields are proposed for update. This comparison of fields with recent email appears in the cleanup example of crm-autopilot, a Small Business plugin skill.